Looking at traffic logs, a data lead at a pharmacy chain notices that a large share of requests hit the inventory bot and then the store-hours bot. He wonders which of their many specialists to combine first. Anthropic's October 2026 article on building agents names three routes toward a single agent loop: merging domain subagents, calling them as tools, or replacing them with skills and tools. For merging, Anthropic advises building a small end-to-end eval before the first merge. Then fold by shared context, beginning with the subagents that get the most use. Good candidates chain on each other's output, touch the same data, or are often called together. A specialist that is followed by the same second specialist in a significant share of production traffic forms a tightly coupled pair, which Anthropic counts as a candidate to merge into one domain agent.